**Seeing which Managed Agents sessions exist on Amazon Bedrock**

To get an overview of Managed Agents sessions on Amazon Bedrock, a client sends a GET request and receives a page of session summaries in an array called `data`, plus cursors for moving to neighboring pages. The request may carry `anthropic-version` and `anthropic-beta` headers, and the endpoint treats both as optional. This operation belongs to the beta Claude API and is named List Sessions, served at the path `/anthropic/v1/sessions`.

```http
GET /anthropic/v1/sessions
anthropic-version: 2026-10-21
anthropic-beta: managed-agents-2026-04-01
```